An application that must keep automatic context summarizing (compaction, beta) working on both an AWS and a Google Cloud deployment can choose from Claude Sonnet 4.6, 5, 5.5 and 5.6; Claude Opus 4.6, 4.7, 4.8, 5, 5.5 and 5.6; Claude Haiku 5.5; and Claude Fable 5, 5.1 and 5.2, using either the Messages API or Managed Agents. With Managed Agents, Claude Haiku 4.5 is a further choice. The two platforms sharing this set are Claude Models on Google Cloud (Anthropic managed) and Claude Platform on AWS.